**If I scroll up to reread something while Claude Code is still writing, will it yank me back down?**

Not in fullscreen rendering, the research-preview renderer you enable with `/tui fullscreen`. It has a behavior called auto-follow, which keeps the view on the newest output. Scrolling up pauses it, so text that arrives afterward doesn't pull you to the bottom.

The pause outlasts the response, too. When Claude finishes streaming, the view remains at the position you scrolled to. To start following again, click the `Jump to bottom` button, scroll down to the bottom, or press `Ctrl+End`, a shortcut that doesn't reach Claude Code from a Mac keyboard.